When video does not show or audio does not start in an app built on the Zoom Video SDK, the sequence of API calls is a likely culprit. Out-of-order calls lie behind many reports of these two symptoms, according to the session lifecycle reference in the partner-built Zoom plugin. That document sits at `partner-built/zoom-plugin/skills/video-sdk/references/session-lifecycle.md` in the GitHub repository anthropics/knowledge-work-plugins. Its claim covers many such problems, not all of them.